`AnthropicOkHttpClient.builder()` in the Anthropic Java SDK has three methods for custom HTTPS/SSL configuration: `sslSocketFactory()`, `trustManager()` and `hostnameVerifier()`. Most applications should leave all three uncalled. The system defaults contain special optimizations, and changing the implementations can lose them. The `your...` names below are placeholders for objects that the application supplies.

```java
AnthropicClient client = AnthropicOkHttpClient.builder()
    .fromEnv()
    .sslSocketFactory(yourSSLSocketFactory)
    .trustManager(yourTrustManager)
    .hostnameVerifier(yourHostnameVerifier)
    .build();
```